Hitting the general weekly limit or the separate Fable weekly limit does not have to end work in Claude Code for an Ultra subscriber. Waiting for the reset is one route, and for a concentrated coding sprint, API usage credits purchased through a Claude Console account are another. To carry on with the Ultra plan itself beyond either weekly limit, the feature to enable is usage credits. Ultra's included monthly API credits can't be applied to those usage credits.